# Questions about login prompts and ignored credentials in Claude Code gateway setups

These answers apply to Claude Code pointed at an LLM gateway, which is a proxy that an organization operates between Claude Code and the model provider.

**My token is in the project's settings and curl works. Why am I asked to log in?**
Timing is the cause. Interactive sessions apply an `env` block from a project's `.claude/settings.json` or `.claude/settings.local.json` only once the first-run wizard and the trust prompt are done. Until then the CLI holds no credential.

**Where should the token go?**
Put `ANTHROPIC_AUTH_TOKEN` in a place that Claude Code reads ahead of first-run setup. The options are managed settings, the `env` block of the user-level `~/.claude/settings.json`, or a shell export:

```bash
export ANTHROPIC_AUTH_TOKEN="$GATEWAY_TOKEN"
claude
```

**What if my gateway reads the `x-api-key` header?**
Use the `apiKeyHelper` setting instead. It holds a command that produces the key, and it goes in `~/.claude/settings.json` or managed settings.

**I set `ANTHROPIC_API_KEY`, and Claude Code ignores it without any prompt. Why?**
In interactive sessions the key requires a one-time approval. Once a key has been declined, Claude Code skips it and doesn't ask a second time. Open `/config` and enable the `Use custom API key` option.

**I removed the gateway configuration and now get repeated login prompts. Is the gateway at fault?**
Usually it isn't. Credential storage is the typical cause in that situation, so treat it as an authentication problem.